# How to bring received contracts into Contract Reasoning

These steps apply to the contracts skill of Anthropic's Claude for Healthcare plugin, which handles contract text as untrusted input and tries to limit damage through structure rather than behavior.

1. **Decide whether you trust the corpus.** The skill's README says not to run it on one you don't trust, whatever protections are in place.

2. **Copy files, not folders.** In Claude Code, a folder's `.claude/agents/` definitions can claim agent names, including this plugin's, and can carry hooks that execute commands. The README describes this as a Claude Code-level issue, reported and being addressed there, which no plugin-side setting fully closes. A recursive copy would bring a hidden `.claude/` with it, so copy the documents into your own project:

```bash
mkdir -p corpora/deal
cp received/*.pdf corpora/deal/
```

3. **Start Claude Code from your own project.** Until the issue is closed, never run it inside a folder received from outside, and never `--add-dir` one.

4. **Expect symlinks to be skipped.** Paths reach the documents server only through `corpus_register` and `corpus_prepare`, in `servers/documents/src/ingest.mjs`. Both canonicalize the root and require a real directory. The scan doesn't follow symlinks, and anything other than a regular file reached through regular directories is reported as excluded.

5. **Prepare OCR if the host is airgapped.** The server opens no outbound connections itself and extracts with the local `lit` and `pdftotext`. Liteparse's OCR, though, fetches `eng.traineddata`, a tesseract language file of about 15 MB, from a CDN on first run and caches it. Pre-stage that file on an airgapped machine. Extraction with `--no-ocr` uses no network.